# How to Page Through All Your Files on the Claude API

List Files (`GET /v1/files`) delivers file metadata one page at a time. These steps collect every page with curl.

**1. Request the first page.** Send the version header and your API key as a bearer token:

```bash
curl https://api.anthropic.com/v1/files \
    -H 'anthropic-version: 2026-10-21' \
    -H "Authorization: Bearer $ANTHROPIC_API_KEY"
```

The body has two parts: `data`, an array of FileMetadata objects that describe the files, and `next_page`, a cursor that points to the following page.

**2. Choose a page size.** With no `limit` query parameter, the page size is `20` items. Any value from `1` to `1000` is allowed, so a larger page means fewer requests:

```bash
curl "https://api.anthropic.com/v1/files?limit=100" \
    -H 'anthropic-version: 2026-10-21' \
    -H "Authorization: Bearer $ANTHROPIC_API_KEY"
```

**3. Follow the cursor.** Copy `next_page` from the response into a variable such as `NEXT_PAGE` and send it back in the `page` query parameter:

```bash
curl "https://api.anthropic.com/v1/files?limit=100&page=$NEXT_PAGE" \
    -H 'anthropic-version: 2026-10-21' \
    -H "Authorization: Bearer $ANTHROPIC_API_KEY"
```

A cursor begins with the prefix `page_` and is opaque. It is not a page number, so pass along the value that an earlier list response gave you instead of building one yourself.

**4. Stop at null.** Repeat step 3 with each new cursor. Once `next_page` comes back null, no results remain and the listing is complete.